SCIM + group mappings pairs SCIM directory sync with role assignment from Identity Provider (IdP) groups in Claude or Claude Console. A user in at least one mapped group is provisioned automatically with the appropriate role, and only to the organization or organizations joined to the parent organization where that group is added. Role and seat type changes propagate automatically from group membership, and revoking group access removes the user automatically. SCIM is limited to Enterprise plans and Console organizations with their own or an Enterprise parent organization.